Linked accounts matter if you use several accounts and migrate Messages API code to Claude Opus 5.6. Each conversation should stay in its original account or in one linked to it. This step applies when the starting model is Claude Opus 5.5, 5, 4.8, 4.7, 4.6, 4.5, 4.1, or Claude Sonnet 5.